**Q: Prompt evaluation vs. prompt engineering: same thing?**

They are related but different activities. In Claude Academy's "Claude with Amazon Bedrock" course, prompt evaluation is the automated testing of prompts. Prompt engineering is the work of improving a prompt you have written so that its outputs are more reliable and of higher quality.

Evaluation leads into engineering. You first test the prompt in an automated way, and then you move on to prompt engineering practices such as structuring the prompt with XML tags. Adding XML tags is therefore an engineering step that changes the prompt, while running the automated tests is the evaluation step that measures how the prompt performs.